Windsor.ai for Paid Media is a plugin in the Claude marketplace, made by Windsor.ai. It lets a user create ad campaigns, change them and report on them from Claude, with the work going through Windsor.ai. Seven ad platforms are covered: Google Ads, Meta Ads (Facebook and Instagram), TikTok Ads, LinkedIn Ads, Microsoft Ads (Bing), Amazon Ads and ChatGPT Ads.